A new data manager sees single crosses, crosses joined by dashes and small letters between carets in a trial's visit table, and cannot tell what separates them. The table is the Schedule of Activities, Section 1.3 of a protocol generated by the clinical-trial-protocol skill in Anthropic's anthropics/healthcare repository. The skill defines three kinds of marking:

```
X = performed; X---X = continuous; Footnotes: ^a^, ^b^, ^c^
```

A lone `X` means the procedure is performed at that visit. `X---X` means it is continuous, and the skill uses it for the concomitant medications row and for adverse event (AE) assessment in the Safety category. The lettered marks point to footnotes; the chemistry panel, for instance, is listed among the laboratory rows with "see footnote".